**Page 2 of the Risk Assessment Document**

Page 2 of the Risk Assessment Document, produced by the risk assessment skill in Anthropic's Bio-Research plugin, is the Risk Mitigation Plan. It covers the top 3 high-risk assumptions, giving for each its current risk level and timeline, why the risk exists, a mitigation strategy and a go/no-go experiment (a test that decides whether to proceed). It also contains contingency plans for failed assumptions and this revised timeline template:

```
Month 0-6:   [Early go/no-go experiments]
Month 6-12:  [Based on go/no-go results]
Month 12-18: [...]
Month 18+:   [...]
```